**`CLAUDE_CODE_PERFORCE_MODE` in Claude Code**

`CLAUDE_CODE_PERFORCE_MODE` protects read-only files in a Perforce workspace when you use Claude Code. Set it to `1`, and three built-in tools change their behavior: Edit, Write, and NotebookEdit refuse to change read-only files. Along with the refusal, they tell Claude to run `p4 edit` first. The setting keeps those tools from overwriting files that are read-only in the workspace.